The maintenance-correlation check in the root-cause-capa skill of Claude for Manufacturing asks whether the machine was serviced, adjusted or repaired shortly before the failures began. The skill's reasoning is that a repair is a change, and a change is a candidate cause, including because it may have been done wrong. Aligned timestamps are needed for this comparison, so the check is gated on `time-alignment.md` verifying. Where alignment fails, the check does not run and the output says so.